Support agents at a car-wash loyalty platform paste all sorts of identifiers into an internal lookup box, and the developer wants the box to recognize which ones stand for a link made through Claude.

Claude Platform OAuth makes these easy to spot. The record of a link to your app is called a connection, and its ID starts with `ocon_`. The lookup box can route any value with that prefix to the table of stored connections.

The `ocon_` prefix covers both kinds of connection. A customer's connection ties the customer's Claude organization to one of your user profiles, which are records in your own Claude organization that stand for customers. A sign-in connection ties a person's Claude account to your app. Because Claude Platform OAuth is a Beta Service, its endpoints, parameters, and behavior can change, and it might not be suitable for production use.